**Undoing a change to prompt text in Claude Code**

Reversing an edit in the Claude Code prompt input was bound to three different keys within about two weeks. The feature first shipped on June 24, 2025, in version 1.0.33, using Ctrl+Z and vim's `u`. On July 7, 2025, version 1.0.44 gave Ctrl+Z the job of suspending Claude Code (`fg` brings it back), so undo became Ctrl+U. On July 10, 2025, version 1.0.45 switched to zsh's undo shortcut to avoid breaking existing Ctrl+U behavior, and that shortcut is Ctrl+_.